# Code Review: A Support Agent with a Second Opinion Loop

**Context.** A pull request covers a support agent on Claude Managed Agents (beta), running on Claude Fable 5.2. The agent answers one customer question at a time. To improve accuracy, the change opens a second session after each reply to grade the answer, and adds two voter agents to the roster of agents available for delegation.

**Comment 1: remove the voters.** An agent that handles questions singly should produce each answer on its own. Extra solvers, checkers, voters or auditors that redo or score the same answer multiply what every answer costs, however important correctness is.

**Comment 2: remove the grading session.** Moving the check into client code does not make it cheaper. A re-check loop, another session or another model call that checks, votes or requests an alternative answer is the same kind of extra pass.

**Comment 3: keep the quote matcher.** The existing function that confirms each cited quote appears word for word in the cited document calls no model, so it is fine. Returning a failing answer to the same session is also fine, a few times at most.

**Comment 4: pursue accuracy inside the agent.** Supply the documents and tools it needs, instruct it in the `system` prompt to check its own work before replying, and lift effort above the model's default using this shape:

```
model: {"id": ..., "effort": ...}
```

On Claude Fable 5.2 and Claude Mythos 5.2, exceed `high` only where a gain has been measured.

**Comment 5: one exception.** If the user explicitly asks for a checker, build it and state what it adds to the cost of every answer.